"How to do it" is the procedure section of the skill template in Anthropic's single agent loop kit (anthropics/single-agent-loop-kit). It comes right after the title section, which gives one or two sentences on what a good result looks like. The procedure section lists the steps that are not obvious, keeps them in order, attaches the reason to each, and names the tools to use. Anything the model would do unprompted is omitted. The template's own wording:

```markdown
## How to do it

The steps that are not obvious, in order, each with the reason behind it. Name the tools to
use. Leave out anything the model would do without being told.
```